A freelance developer has been hired to build several Zoom integrations for one client and wants worked patterns to compare before sketching an architecture. The partner-built Zoom plugin in the anthropics/knowledge-work-plugins repository, a Claude plugin for planning, building and debugging Zoom integrations, has a rivet-sdk skill that describes five high-level Rivet scenarios:

1. A Team Chat standup bot with channel intelligence.
2. An ISV (independent software vendor) admin automation service.
3. Video SDK API operations with a recording workflow.
4. An AWS Lambda event receiver deployment.
5. A multi-tenant event router.

Each scenario lists the Rivet modules involved, a numbered flow and two risks, and the first three also name the authentication type. The developer can match each client request to the nearest of the five and check the listed risks before writing code. The file is `skills/rivet-sdk/scenarios/high-level-scenarios.md` inside `partner-built/zoom-plugin`.